**Reference: tools in the BlackRock Advisor Center connector**

The Claude marketplace on claude.com lists BlackRock Advisor Center as a connector for financial advisors who build, analyze, and compare portfolios. It makes Advisor Center 360° insights and analytics available in Claude. Its listing names 24 tools, which are grouped below by what their names suggest.

**Analysis (nine tools).** Seven names share the `analyze_` prefix, and two more concern performance comparison and wealth projection.

- `analyze_characteristics`
- `analyze_esg`
- `analyze_fund_health`
- `analyze_opportunities`
- `analyze_portfolio`
- `analyze_risk`
- `analyze_scenarios`
- `compare_performance`
- `project_wealth`

**Portfolios and models (nine tools).** Four names refer to portfolios, three to household portfolios, and two to models.

- Portfolios: `create_portfolio`, `clone_portfolio`, `get_portfolio`, `list_portfolios`
- Household portfolios: `create_household_portfolio`, `clone_household_portfolio`, `list_household_portfolios`
- Models: `get_model`, `list_models`

The verbs differ among these three sets. Portfolio tools use create, clone, get, and list. Household portfolio tools use create, clone, and list. Model tools use get and list.

**Search, links, and other (six tools).** Two names refer to search, two to links, one to the analysis date, and one to terms.

- Search: `search_products`, `search_securities`
- Links: `build_comparison_link`, `get_advisor_center_link`
- Analysis date: `get_analysis_date`
- Terms: `acknowledge_terms`